**Levels of configuration in a Claude Message Batch (Java)**

A Message Batch is built from three nested builders in the Claude Java SDK, and each setting has a home at one level. The batch as a whole is submitted to the Message Batches API, which handles its Messages API requests asynchronously.

The innermost builder, `BatchCreateParams.Request.Params`, describes one model call with methods such as `.model()`, `.maxTokens()`, `.addUserMessage()` and `.addTool()`. The middle builder, `BatchCreateParams.Request`, wraps that call and labels it with a `customId`. The outer builder, `BatchCreateParams`, gathers the requests, and it is also where betas are named with `.addBeta(...)`.

The beta `output-300k-2026-03-24` illustrates how the levels cooperate. A request states its output limit at the innermost level through `.maxTokens()`. The cap on that limit rises to 300,000 through a setting at the outer level:

```java
BatchCreateParams.builder()
    .addBeta("output-300k-2026-03-24")
    .addRequest(request)
    .build();
```

Here `request` is a finished `BatchCreateParams.Request`. Two further conditions apply. The model must be one that supports the beta, which rules out Claude Opus 5.6 and Claude Sonnet 5.6. The batch must also use the SDK's beta side: it is submitted through `client.beta().messages().batches()`, and the `BatchCreateParams` in the snippet is the one imported from `com.anthropic.models.beta.messages.batches`.

Output follows the same division between batch and request. On the beta path, `BetaMessageBatch` represents the whole batch, and `BetaMessageBatchIndividualResponse` represents the outcome of one request. Without the `Beta` prefix, the names `MessageBatch` and `MessageBatchIndividualResponse` refer to the non-beta classes.